# How to build an MCP server panel with the TypeScript Agent SDK

This guide maps the controls of a server-management panel to methods on the `Query` object, the value that `query()` returns.

1. **Swap the server list.** `setMcpServers(servers)` replaces the MCP servers that it manages: those added through it and in-process SDK servers. It resolves with an `McpSetServersResult` that names the servers added, the servers removed and any errors.
2. **Add a reconnect button.** `reconnectMcpServer(serverName)` reconnects a server by name.
3. **Add an on/off switch.** `toggleMcpServer(serverName, enabled)` enables or disables a server. Turning one off disconnects it and removes its tools. The Claude Code version that toggling needs depends on the kind of server.
4. **Add a "review these tools" option.** `setMcpPermissionModeOverride(serverName, mode)` gives one server's tools a stricter mode than the session's, and `null` clears it. It works only in streaming input mode, on TypeScript SDK v0.3.187 or later. The override takes effect only while the session is in `bypassPermissions` or `auto` mode.
5. **Render widgets.** `readMcpResource(serverName, uri)` reads one MCP Apps `ui://` resource from a connected server and resolves with an `SDKControlMcpReadResourceResponse`. It is alpha and needs SDK v0.3.280 or later.

```typescript
import { query } from "@anthropic-ai/claude-agent-sdk";

async function reviewThenRelease(q: ReturnType<typeof query>) {
  await q.toggleMcpServer("tickets", true);
  await q.setMcpPermissionModeOverride("tickets", "default");
  // later
  await q.setMcpPermissionModeOverride("tickets", null);
}
```

Names can collide. Suppose `tickets` is also defined in a settings file such as `.mcp.json` or `~/.claude.json`. The reconnect and toggle methods then act on the server that your code configured through `mcpServers` or `setMcpServers()`, and not on the settings-file entry. That order of resolution requires Claude Code v2.1.257 or later.